An engineering manager wants his new hires to check their own understanding as they learn Claude on Vertex AI, and he has started writing review questions by hand in a shared document. He can stop, because the Claude Academy course "Claude with Google Cloud's Vertex AI" already contains 9 quizzes. Eight of them sit at the ends of the topic modules: accessing Claude with the API, prompt evaluation, prompt engineering techniques, tool use with Claude, Retrieval Augmented Generation, features of Claude, Model Context Protocol, and agents and workflows. The ninth is the final assessment quiz. After that quiz, the course outline lists a completion badge. His team can take each module's quiz as they finish it and then sit the final assessment.